Assessing a basis trade, which is a position on the price gap between a bond and a bond futures contract, is a task the LSEG plugin for Claude covers. The plugin finds the cheapest-to-deliver bond, works out both gross basis and net basis, and sets implied repo against market repo. Its marketplace listing files these steps under the workflow name Bond Futures Basis.